A small design agency has never deployed any Claude Code policy to its computers. Its part-time admin, Ines, now wants the Claude desktop app to stop running scripts in HTML files opened during SSH and WSL sessions.

The managed key `disableRemotePreviewScripts` does that, but a first deployment needs two extra steps. When the computer running the desktop app receives no other Claude Code managed settings, Ines also sets `parentSettingsBehavior` to `"merge"` in the managed settings she creates:

```json
{
  "disableRemotePreviewScripts": true,
  "parentSettingsBehavior": "merge"
}
```

The second step concerns the agency's Windows machines. Creating a managed settings file there makes users lose WSL sessions until she allows them. The script key itself requires Claude Desktop v5.1231.0 or later for the Browser pane and v7.37095.0 or later for the file pane.